**This one has me stumped. My plugin sits in `~/.claude/skills/` with its manifest, yet `claude plugin list` skips it entirely. There's no error anywhere, not even in `/plugin`. What would cause total silence?**

Check whether managed settings block skills-directory plugins. In Claude Code, a skills-directory plugin is a folder in a skills directory that contains `.claude-plugin/plugin.json`. These normally load at session start with no flag and no install step, but an administrator can block them.

The pattern you describe is the one that points to this check: the plugin is in a skills directory, `claude plugin list` doesn't print it, and neither that command nor the `/plugin` manager reports an error. Your administrator controls that block.